To try out hint wording for a crossword app, a puzzle editor keeps hand-editing a long signed curl command aimed at Claude on Amazon Bedrock, and one stray quote breaks it each time. Production traffic for the app is routed through US regions, and she wants her experiments to follow the same path.

The `ant` CLI sends the request in a few short lines. The `ANTHROPIC_BEDROCK_REGION` environment variable names the AWS region, and the `us.` prefix on the model ID picks the US regional endpoint of `bedrock-runtime`:

```bash
ANTHROPIC_BEDROCK_REGION=us-west-2 ant messages create \
  --model us.anthropic.claude-opus-5-6 \
  --max-tokens 1024 \
  --message '{role: user, content: "Write a crossword clue for HARBOR"}'
```

The region has to be one that the prefix covers, and `us-west-2` falls under `us.`. Models numbered 4.6 or lower need an earlier API version on Bedrock, since they don't support `2026-10-21` there.